**Q: We run a proxy in front of Amazon Bedrock that checks Okta tokens. Can Claude Desktop users just sign in with Okta and go through it?**

Yes, that is what identity provider sign-in is for. It is available in Claude Desktop on 3P (third-party inference) from Claude Desktop 2.7032.0 onward. It fits when a proxy in front of Amazon Bedrock validates tokens from an OpenID Connect identity provider such as Microsoft Entra ID or Okta.

Each user signs in with the identity provider. The app then sends that user's token as `Authorization: Bearer` on every inference request to the proxy at `inferenceBedrockBaseUrl`. The proxy calls Amazon Bedrock with its own AWS credentials, so per-user identity is seen at your proxy.